The `repo` parameter of a Claude Code deep link takes a GitHub slug in `owner/name` form. Claude Code resolves the slug to a local clone that it has seen before and starts the session there:

```text
claude-cli://open?repo=acme/payments
```

If the user who clicks has no matching clone, the session opens in that user's home directory instead.